The `.with_raw_response...(...)` call itself often shows whether its result needs awaited body reads in the `anthropic` Python SDK 1.x: if the call is preceded by `await`, reads such as `parse()` and `text()` are awaited too. The other evidence is the client that the accessor hangs off, since `AsyncAnthropic` and the other `Async*` platform clients return `AsyncAPIResponse`. The enclosing function alone is not a sufficient basis for the decision.

```python
raw = await client.messages.with_raw_response.create(...)  # awaited call
message = await raw.parse()                                # awaited read
```